Before a colleague installs a new add-on for Claude, the IT administrator at a small distributor wants to know which outside server it will talk to, so he can recognize the address when it shows up. For the XO Medtech plugin in the Claude marketplace, the listing answers this directly. Among the things it includes is a connector, the piece that links Claude to an outside service, and this one is named Xo. Xo connects to `mcp.xomedtech.com`. The administrator writes down both details, the name Xo and the host `mcp.xomedtech.com`, as the connection that the XO Medtech plugin brings along with its skills for campaign work.